A front-end developer at a design agency builds a web app in which Claude asks clients to pick between page layouts. The choices arrive without any sample of each layout, and she wants something that the browser can render beside every option.

The TypeScript Agent SDK covers this with `ToolConfig`, the type that configures built-in tool behavior:

```typescript
type ToolConfig = {
  askUserQuestion?: {
    previewFormat?: "markdown" | "html";
  };
};
```

Setting `askUserQuestion.previewFormat` does two things. It opts into the `preview` field on the options of `AskUserQuestion`, the built-in question tool, and it sets the format of that field's content. The accepted values are `"markdown"` and `"html"`. For her web page, the `ToolConfig` value is `{ askUserQuestion: { previewFormat: "html" } }`.

The samples were missing because previews are opt-in: with `previewFormat` unset, Claude does not emit them.